**IAM authentication for self-hosted workers on Claude Platform on AWS**

IAM is how a self-hosted Claude Managed Agents worker authenticates on Claude Platform on AWS. The worker is the developer's own process that executes an agent's tools in a `self_hosted` environment, and on this platform IAM takes the place of an environment key. A limitation comes with the same setup: sessions there can't attach memory stores. Both points are tied to Claude Platform on AWS.